**Our organization has layered clearance levels. My understanding is that Anthropic intended to have Claude Tag check the requester's own permissions too, not only the channel's. Correct?**

Yes, as a future plan. In its article on agent identity in Claude Tag, Anthropic said it planned an identity-aware overlay for organizations with more complex clearance structures. The overlay would add user-level checks on top of the agent's scope, so that Claude only acts when both the channel's profile and the requesting user's own permissions allow it. That differs from the agent identity model the article describes, where Claude uses its own accounts: there, a channel member without direct access to a repo can ask Claude to read it if the channel's profile grants Claude that permission.